**Q: I've used swap pricers before. Am I right that LSEG's `ir_swap` makes you list templates first and price afterwards?**

You have it right. On LSEG's LFA MCP Server, the connector behind the LSEG Financial Analytics Plugin, `ir_swap` prices interest rate swaps in two phases. Phase one lists templates by currency or index. Phase two prices swaps at the tenors you specify. The results are par rates, DV01 and NPV. It is the only tool in the plugin's Swaps category, which carries the placeholder `~~swaps`.